**We run the same custom Agent Skills on the Claude API, claude.ai, and Claude Code, and the copies have drifted apart. What's the sane way to manage this?**

Make Git the single source of truth for the Skill source files, and build your own synchronization process from there. Custom Skills do not sync across those three surfaces, and each requires separate uploads and management, so keeping the copies consistent is your organization's job.

Each Skill directory, with its `SKILL.md` and bundled files, maps to one Git-tracked folder. Reconcile the drifted copies into that folder first. From then on, make changes in the repository, review them through pull requests, and have your process carry the approved files to each surface you use.